An operations team at a ferry company wants Claude to inspect its Google Kubernetes Engine clusters from Slack during incidents. Every such request is refused, and Anselm, the administrator, has added IAM permissions twice with no change.

The refusals come from **Block requests that mint new credentials**, which is on by default for Google Cloud identities in Claude Tag's federated agent access. It refuses all requests to certain services, currently including Google Kubernetes Engine, whatever IAM would allow.

When Claude needs one of the refused services, Anselm's fix takes two steps. He removes the identity in the **Cloud roles** table, then connects it again with the **Block requests that mint new credentials** checkbox cleared. After that he relies on IAM alone, so he trims the extra permissions he added. Any **Path prefixes** limits from the old connection must be set again.